**Globs and trailing slashes under shell variables in Claude Code**

Claude Code's critical-path check, which protects directories such as the filesystem root from `rm` and `rmdir`, flags a glob or trailing slash placed directly under a shell variable:

```bash
rm -rf "$DIR"/*
```

If `$DIR` is empty, this becomes a removal from the filesystem root. The same form under a positional parameter such as `$1` or `$@` is flagged when nothing in the command gives that parameter a value:

```bash
rm -rf "$1"/*
```